`allowAllClaudeAiMcps` loads the claude.ai connectors that Claude Code fetches itself next to the servers in `managed-mcp.json`, the file that gives an organization exclusive control over MCP servers. It has effect in managed settings sources and nowhere else. One exception applies to cloud sessions: if the host running a cloud session has a `managed-mcp.json`, that session's connectors stay suppressed.